**One glance before the pipeline meeting**

Before each Monday meeting, a VP of sales named Gordon wants to know which rival is hurting the team most and whether things are improving. Today he compares three separate reports.

A competitive intelligence dashboard created by Claude from CRM data and competitive research can open with an overview page that answers this. It can include:

- **Competitor cards** showing win rate, trend direction, average deal size and sales cycle for each rival.
- **Pattern detection**, which highlights key patterns along with frequency data.
- **Comparative metrics**, which place the win rate against each competitor side by side. One example dashboard showed 72% vs DataGuard, 81% vs BackupPro and 68% vs SecureVault.

Gordon connects his CRM, such as HubSpot or Salesforce, asks Claude to analyze closed-lost deals naming his competitors, and requests a dashboard with these overview elements.